No threshold needs configuring for the Claude API to summarize old turns at its 150K-input-token default. A Python loop on a supported model (Opus 4.6+, Sonnet 4.6+, or Fable / Mythos 5/5.1/5.2) repeats the same two settings with the full history each turn, and the beta compaction feature triggers by itself:

```python
def chat(user_message: str) -> str:
    messages.append({"role": "user", "content": user_message})
    response = client.beta.messages.create(
        betas=["compact-2026-01-12"],
        model="claude-opus-5-6",
        max_tokens=16000,
        messages=messages,
        context_management={"edits": [{"type": "compact_20260112"}]},
    )
    messages.append({"role": "assistant", "content": response.content})
    return next(block.text for block in response.content if block.type == "text")
```